Idle servers in a Kubernetes cluster gave a developer at a comic book distributor an idea: run the company's inventory agents on its own machines. She knows what she wants to deploy but not how to get started, and a coworker recalls that another department already set up something similar.

The product is self-hosted Claude Managed Agents, and access is granted by request. There are two routes:

- **No access yet:** contact your Anthropic account team to request it.
- **Access already granted:** if you belong to a Claude Console organization that has it, sign in to the Claude Console at https://platform.claude.com and switch to that organization.

The coworker's memory makes the second route worth checking. If she is a member of an organization that already has access, signing in and switching to it is what she does. Otherwise, her next step is a message to the Anthropic account team.